A publishing house's automation, maintained by Samuel, configures Claude for each new book's Slack channel. One run returns an error, yet a lookup afterwards finds the channel, without the settings he sent. He wonders whether to delete it and start over.

There is no need to. In the Claude Tag API, which is in beta for organizations on a Claude Enterprise plan, a code in `error.details.error_code` that begins with `slack_channel_set_up_` describes this partial outcome: the channel was set up, but the settings in the request weren't saved.

Samuel corrects the values in `settings` and sends the same `POST /slack_channels` request again. Repeating it is safe, because for a channel that is already set up the request applies the settings and returns the same channel. Deleting would be the worse choice, since removing a channel can't be undone.